**Worked example: an exact-match eval from completion to score**

The Claude Cookbook recipe "Building evals" (published March 3, 2024) uses the Anthropic Python SDK to test whether Claude can count an animal's legs. Every eval item pairs an input with a "golden answer", the reference that the model's output is compared against. Here the golden answers are strings such as `"2"`, `"0"` and `"5"`.

```python
from anthropic import Anthropic

client = Anthropic()
MODEL_NAME = "claude-opus-4-8"

def build_input_prompt(animal_statement):
    user_content = f"""You will be provided a statement about an animal and your job is to determine how many legs that animal has.
<animal_statement>{animal_statement}</animal_statement>
How many legs does the animal have? Return just the number of legs as an integer and nothing else."""
    return [{"role": "user", "content": user_content}]

eval = [
    {"animal_statement": "The animal is a human.", "golden_answer": "2"},
    {"animal_statement": "The animal is a snake.", "golden_answer": "0"},
    {
        "animal_statement": "The fox lost a leg, but then magically grew back the leg he lost and a mysterious extra leg on top of that.",
        "golden_answer": "5",
    },
]

def get_completion(messages):
    response = client.messages.create(model=MODEL_NAME, max_tokens=5, messages=messages)
    return response.content[0].text

outputs = [get_completion(build_input_prompt(question["animal_statement"])) for question in eval]

for output, question in zip(outputs, eval, strict=False):
    print(f"Animal Statement: {question['animal_statement']}\nGolden Answer: {question['golden_answer']}\nOutput: {output}\n")

def grade_completion(output, golden_answer):
    return output == golden_answer

grades = [
    grade_completion(output, question["golden_answer"])
    for output, question in zip(outputs, eval, strict=False)
]
print(f"Score: {sum(grades) / len(grades) * 100}%")
```

The helper `get_completion` sends one request and hands back the text of the first content block, and the list comprehension repeats it for every item. A limit of `max_tokens=5` goes with answers that are only an integer; the recipe's open-ended eval uses 2048 instead.

The print loop comes before any grading and puts statement, golden answer and output next to each other for a quick look. After that, the grader is a single equality test. Its True/False results form a list, and the share of True values times 100 is the score. In the recipe's recorded run, the outputs were 2, 0 and 5, and the score was 100.0%.